**Our service has to run the same Sonnet model on Google-managed Google Cloud and both kinds of Foundry, with adaptive thinking. Which versions cover all three?**

Three versions do: Claude Sonnet 5.6, Claude Sonnet 5.5, and Claude Sonnet 5. Each supports adaptive thinking through the Messages API on Claude Models on Google Cloud (Google managed), Microsoft Foundry (hosted on Anthropic), and Microsoft Foundry (hosted on Azure). In this mode Claude works out per request whether reasoning would help, and you ask for it with:

```json
{"thinking": {"type": "adaptive"}}
```

Claude Sonnet 4.6 covers only two of your three targets. It is listed for Google-managed Google Cloud and Anthropic-hosted Foundry, but it is missing from the Azure-hosted Foundry list.